**We run Infor M3, not NetSuite. Which parts of the Claude for Manufacturing ERP scope write-up change for us?**

The lines that differ in the plant profile's `### ERP scope` section for Infor M3 are Calls, Company / division, Facilities and Warehouses, Cost fields, Operation time unit, and Source of truth. Company and division are taken from the signed-in user. Four of those lines appear in the plugin's sample like this:

```markdown
- **Company / division:** 400 / AAA (from the signed-in user)
- **Facilities:** A01 - **Warehouses:** 001
- **Operation time unit:** minutes - confirmed 2026-11-06
- **Source of truth:** items, sales orders, work orders - Infor M3 connector
```

The values shown are examples from the `onboarding` skill's `erp-scope.md`. Operation time unit records the unit in which the plant's work centers report setup and run time.